**Reinstalling Claude Code on an SSH host from the Desktop app**

A reinstall of Claude Code on the remote machine can be triggered from inside the Claude Code Desktop app when an SSH session reports that the program is absent or would not launch. Resending your message does it, and so does the **Try again** button. The reports that call for this step are `Claude Code is missing on the remote host` and `Couldn’t start Claude Code on the remote host`.